Rafael looks after the computers at a small architecture office. A colleague wants to let Claude send client updates, and Rafael asks three things: what secret has to be stored, how much access Claude gets, and how to switch it off.

Bird's listing for its Claude marketplace plugin answers each one. Users sign in with Bird when they connect, so there is no API key to paste and no secret sitting in a config file. Claude gets only the permissions the signed-in user already holds, which means the colleague's own Bird access sets the limit on what Claude can do. Those permissions can be revoked from the user's Bird profile.

The setup is therefore to add Bird to Claude and complete the Bird sign-in. Ending access later means opening the Bird profile and revoking the permissions there.